**Should today's mismatch open a ticket?**

Usually not on first sight. When stored attestation activities disagree with current Security posture results from the Compliance API, hold off until the next run that actually reads the organization confirms the disagreement. Two situations differ. A failing check that might be displayed as Passed (decision-table row 6) gets immediate action. An activity missing from your store (rows 10 and 11) goes through the placeholder rules. All of these carry the daily check's Look into verdict.